AI Fluency, as taught in the Claude Academy course Claude 101, comprises four competencies. They are Delegation, Description, Discernment, and Diligence. The course places AI Fluency under the topic of getting better results from Claude, Anthropic's AI assistant, alongside iterating on first responses and fixing generic output or the wrong tone with more specific context.